Samuel logs which version of his team's plugin collection each check covered. A zip downloaded from his Git host came back with a commit hash, a hand-made zip came back without one, and neither showed a branch.

This matches how Validate Plugin Marketplace Archive fills its report. For an uploaded archive, `ref` is null, and `commit_sha` is the full SHA recorded in the archive's comment, as a Git host's download writes it. That value is not verified, and it is null if none is recorded.

For a public GitHub repository checked with Validate Plugin Marketplace Repository, `commit_sha` is the commit that was read. `ref` is the branch read by name; it is null for a request by commit SHA, or when no branch is named or set and the default branch was read.

The Plugins API is for Claude Enterprise only, not Claude Platform (Claude Console) or organizations with HIPAA readiness enabled.